A music label's catalog-tagging job polls its agent run and emails an archivist "paused, please top up" as soon as the reported spend equals the $12.00 limit. Now and then the archivist opens the run and finds it still working.

The comparison is the bug. In Claude Managed Agents, a session's reported `list_cost` (its consumption at public list rates) is rounded to the nearest cent, while enforcement of the session budget compares exact amounts. Rounding can shift the reported figure up to half a cent in either direction. An exact total just under the cap of `"1200"` cents can be reported as $12.00, and that session is not yet paused.

The job should send its email on `stop_reason: budget_reached`, which accompanies the `idle` status at the cap. The 400 returned for a `user.message` at the cap is the other reliable signal. The reported figure is not one.